**Q: I came across an Anthropic Code with Claude session about proactive agent workflows that mentions "routines." What are those supposed to do?**

Routines are a feature of Claude Code. The abstract for that Code with Claude session describes them as turning Claude Code into "a proactive teammate that reads your repo and opens a PR before you've opened your laptop." PR is short for pull request, a proposed set of changes to a repository.

In that picture, the developer does not have to be at the keyboard for the work to begin. Claude Code reads the repository and opens the pull request first, so it is already there when the developer sits down. This wording is Anthropic's own description in the session abstract.